The trust policies on `TranscriptsRole` and `ReviewRole`, in the Enterprise Frontier Safeguards (EFS) CloudFormation template for a customer-held S3 bucket on Claude Platform, admit only roles with no path in AWS account `804820989669`. The caller must belong to Anthropic's AWS organization (`aws:PrincipalOrgID`), use a source identity (job label) listed for that role, and match `anthropic-storage-broker-*` for transcripts or `anthropic-review-broker-*` for review. It must also present this external ID, whose shorter form applies when no user profile ID is set:

```yaml
sts:ExternalId: {"Fn::If": [HasUserProfileId, {"Fn::Sub": "anthropic-efs:${OrganizationId}:${UserProfileId}"}, {"Fn::Sub": "anthropic-efs:${OrganizationId}"}]}
```